**Q: Is there a switch to turn thinking off for an agent in Claude Managed Agents? On the Messages API I'd just send `"type": "disabled"`.**

There's no such switch. An agent in Claude Managed Agents has no `thinking` field, so you can't pick `"disabled"`, `"adaptive"`, `"enabled"` or any other thinking type for it. Managed Agents sets the thinking configuration itself.

What you get depends on the model that the agent runs on. On most models, it's adaptive thinking, in which Claude determines whether and how much to think. On Claude 4.5 models, such as Claude Opus 4.5 and Claude Haiku 4.5, it's extended thinking, in which Claude thinks against a token budget. That budget is fixed, and you can't change it.